**Every search came back empty. How is Brand Voice discovery supposed to handle that?**

When all searches return empty results, Claude is instructed to flag the discovery as "low coverage". That rule comes from the error handling in the discover-brand skill of Tribe AI's Brand Voice plugin for Claude Cowork, which searches connected platforms for brand materials such as style guides and pitch decks. Along with the flag, Claude should suggest two remedies: the user can provide documents manually, or check the platform connections. This rule covers the case where all searches come up empty; a permission error on one connected platform falls under a separate rule.